**Q: New to this repo. How does `run_analysis` get turned on in the `commerce-agents` merchant agent, and what keeps it from running on and on?**

Set `enable_analysis`. With it set, `analysis.py` in the `merchant_agent_runtime` package builds the `run_analysis` delegate. Two limits bound it. A single run stops at `analysis_timeout_s`, and the executor allows `max_delegate_calls_per_turn` runs in one turn, so both the length of a run and the number of runs per turn are capped. While a run is going, the delegate's status lines reach the portal as `progress` events.